**Reaching an unmodified MCP server that uses an `http://` token endpoint**

When an MCP server's OAuth token endpoint runs on `http://` and you want to leave the server as it is, Claude Code can still connect, at a cost. Your credentials may travel without encryption, and the issuer check that guards against mix-up attacks no longer stops a sign-in to any server you use. An HTTPS token endpoint is the better solution to `Refusing to send credentials to non-https token endpoint`. The workaround is a fresh sign-in after launching Claude Code with:

```text
MCP_SDK_GENERATION=v1
```